**Choosing how to serve managed-agents sessions on your own infrastructure in TypeScript**

Serving managed-agents sessions from a self-hosted environment can be done with one complete component or with separate pieces, all under the beta namespace of the Anthropic TypeScript SDK. If you want everything handled together, use the full worker, `client.beta.environments.work.worker({ ... })`. If you need to watch individual tool calls or control the work lifecycle in your own code, combine the two smaller pieces instead: the poller, `client.beta.environments.work.poller(...)`, and the session tool runner, `client.beta.sessions.events.toolRunner(...)`.